# Design note: serving a documentation site to Claude Code

**Goal.** We want to recognize Claude Code traffic in our server logs and give it a convenient format.

**Which tool reaches our pages.** Claude Code has two built-in web tools. WebSearch queries Anthropic's web search backend and hands Claude titles and URLs. It does not fetch the pages in its results. When Claude wants to read one of our pages after finding it in a search, the follow-up goes through WebFetch, so WebFetch is the tool we design for.

**Recognizing requests.** WebFetch sets a `User-Agent` header that starts with `Claude-User`. Our log filter should match that string as a prefix and not as the entire header value.

**Choosing a format.** The `Accept` header on WebFetch requests prefers Markdown over HTML. Content negotiation is the mechanism by which a server picks a response format from such a header. If our server supports it, we can return Markdown directly to these requests.

**Offering our own search.** Some of our readers would like Claude Code to use our site search in place of the built-in one. The way to use a different search provider in Claude Code is to add an MCP server that exposes a search tool. An MCP server is an external server that adds custom tools to a session, so we would publish one and readers would connect it.